**Can I tell how old a project is from Claude's chat project usage data? Is that date always filled in?**

Each row returned by Get Chat Project Usage in the Claude API has a `created_at` field, the project's creation timestamp in RFC 3339 format:

```json
{ "created_at": "2019-12-27T18:11:19.117Z" }
```

It isn't guaranteed to have a value. `created_at` is null if the project was deleted before attribution was recorded, so check for null before handing it to a date parser. The endpoint is `GET /v1/organizations/analytics/apps/chat/projects`, which is available to organizations on a Claude Enterprise plan and requires an API key with the `read:analytics` scope.